**Q: Why not grid-search every latency setting for my Claude workload against every other? That seems the most rigorous option.**

Cost rules it out. A full cross of every latency lever with every other lever is unaffordable on any real eval. A lever here is any change that could make the workload faster, such as caching, a different model or a different effort level, and each lever added to a full cross multiplies the number of setups to run.

A measured latency search, which weighs many changes to a Claude API workload on an eval, therefore goes in stages in a fixed order. It also takes one workload at a time, so an application with two Claude workloads runs the staged sequence for each.